**I'm new to this one. What kind of CRM is Supersei, and if I connect it to Claude, does Claude only look at my data or can it change things too?**

Supersei's Claude marketplace listing calls it "a sales CRM for teams that live on WhatsApp and the phone." The Supersei CRM connector goes beyond looking: it lets Claude both read your Supersei workspace and run it on your behalf. Claude does this as you, and the permissions it has are exactly the ones your own Supersei user has. In practice, Claude can reach and change what you could reach and change yourself, and it gains no wider access than that.